Rough notes, a report or a document can be converted into a slide deck inside Claude, and a complete presentation can also be produced from nothing more than a topic, an outline or a prompt. Both capabilities appear among the available features of Brightdeck, a plugin in the Claude marketplace that creates PowerPoint-compatible presentations and slides.